**Q: My hook script reads the file path it's handed and falls over when the file isn't there. What's the recommended way to deal with that?**

This is the "uncaught exceptions" pitfall described in the plugin-dev plugin's hook-development advanced reference (`anthropics/claude-plugins-official`). The bad version runs `cat "$file_path"` directly, which fails if the file doesn't exist. The recommended version tests `[ ! -f "$file_path" ]` first. When the file is missing, it writes a JSON object with `"continue": true` and the `systemMessage` "File not found, skipping check" to stderr, then exits 0.

```bash
# BAD: Script crashes on unexpected input
file_path=$(echo "$input" | jq -r '.tool_input.file_path')
cat "$file_path"  # Fails if file doesn't exist
```

```bash
# GOOD: Handles errors gracefully
file_path=$(echo "$input" | jq -r '.tool_input.file_path')
if [ ! -f "$file_path" ]; then
  echo '{"continue": true, "systemMessage": "File not found, skipping check"}' >&2
  exit 0
fi
```